Proving that today's Access Transparency transparency log (beta) still contains everything yesterday's did requires yesterday's signed checkpoint. Noticing that an event is now served differently requires a record of how it looked before. Anthropic's verifier keeps both between scheduled passes: as its last step, each `axt-verify run` saves the checkpoint it just verified along with its progress, and the next pass begins there, proving an append-only extension and comparing previously verified events with the record. The location of that file is set by the `--state` flag.